# Troubleshooting: Claude behaves unexpectedly in one Slack channel

**Applies to:** the Claude Tag API (beta, Claude Enterprise organizations only).

**Symptom:** Claude is off in a channel, and you can't tell why. Unexplained behavior in one channel is a standard reason to audit Claude Tag settings. The other two are locating access to a sensitive system and reporting on every channel's configuration.

**Diagnosis:** Look up the channel's `slch_` ID by its Slack ID, and read the channel with inherited values. In Python:

```python
client = anthropic.Anthropic()

channel = client.beta.organization.claude_tag.slack_channels.retrieve(
    "slch_011CZkZmRt4vNq8sHbYw2KdX",
    include_inherited=True,
)
```

Java and PHP name the option `includeInherited`, while C# and Go use `IncludeInherited`. Suppose `settings.enabled` is `false` and `sources` contains this:

```json
{
  "enabled": {
    "type": "slack_workspace",
    "slack_workspace_id": "slws_011CZkZnWa7xPc3uJfZe5LgT"
  },
  "instructions": [{ "type": "slack_default" }],
  "guest_policy": { "type": "default" }
}
```

The workspace named by `slack_workspace_id` turned Claude off. Had the channel done so, the type would be `slack_channel`, with a `slack_channel_id`. The instructions come from `slack_default`, the organization's Slack defaults set in claude.ai. The guest policy shows `default`, the built-in value that applies because no level sets one.

**If your parser fails on `instructions`:** that entry is a list. Every level's instruction text is joined, so code that expects one object there will not match the response.

**If the lookup finds no channel:** in a Slack Enterprise Grid, repeat it with the Grid's ID. If that also finds nothing, read the workspace with inherited values.

**If you need to know who made the change:** use Claude Tag Activity Feed events. Checking channels against configuration that you keep is a job for syncing settings from version control.